A launch date for an online booking feature has moved by two weeks, and the program manager responsible has three groups to tell. The leadership team, the developers, and the clinics that use the software all need the news, and he knows a single email will not suit every group.

The Product Management plugin in the Claude marketplace on claude.com addresses this with one command:

```
/stakeholder-update
```

It generates stakeholder updates tailored to an audience, and the plugin's listing names three: executives, engineering, or customers. Those map onto his situation directly, with leadership as executives, the developers as engineering, and the clinics as customers. Communicating with stakeholders is one of the parts of the product management workflow that the plugin covers, alongside specs, roadmaps, research, competitor analysis, and metrics.